Late in a contract for a property management firm, freelance developer Owen has a tenant-support agent running on Claude Opus 5. He has heard that he can now give the agent an extra tool partway through a chat without losing his cache, and he needs to know how to switch that on.

Access comes through a header. Anthropic's changelog entry of July 24, 2026, which announced the Claude API beta for adding or removing tools mid-conversation, tells developers to send this header with their requests:

```
mid-conversation-tool-changes-2026-07-01
```

The date inside the name, 2026-07-01, differs from the announcement date, so Owen copies the string exactly. With the header sent, he can change the conversation's tool list from one turn to the next and the prompt cache stays intact. His model qualifies, since the beta was announced for Claude Opus 5 along with Claude Fable 5, Claude Mythos 5, and Claude Opus 4.8.